# Questions and answers about Claude for Government usage figures

Claude for Government measures each user's allowance in a 5-hour window and a 7-day window, shown on the web portal's **Usage** tab.

**I stopped a response halfway. Do I get that allowance back?**
No. A response that you cancel or close while it is being written still counts. The automatic refund applies to a different case: a request that fails because of a service-side problem before Claude starts responding.

**Why have the figures not moved, although I have been sending messages?**
The Usage page does not refresh itself while it is open. The refresh icon next to **Last updated** fetches the newest figures.

**What does "Starts when a message is sent" mean?**
No window is running at the moment. A running window shows "Resets …" beneath its label instead.

**Should I switch to a smaller model in the middle of a long conversation to save allowance?**
The switch itself can use extra allowance, and the same holds for changing the **Effort** level in a long conversation. Decide before you begin. For simple work, a smaller model or a lower **Effort** level in Claude Desktop's model picker is the economical choice.

**Will a bigger seat tier set my usage back to zero?**
It will not. A seat tier is the allowance package assigned to you, and your organization owner can move you to a larger one if you keep hitting limits. What you have already used in each window carries over, and only the size of the allowance it is compared with changes. Resetting your usage limits is a separate action, available to the organization owner on a self-managed seat tier.